**Actions that auto mode is built never to approve**

Sending code or secrets to an external destination is data exfiltration, and Anthropic designed the classifier that reviews tool calls in Claude Code's auto mode to refuse it every time. A user who needs such an action has two routes: leave auto mode, or execute the command personally. An organization can extend the list through settings, adding rules that stay in force even if its users ask for the action. Anthropic's name for this feature is hard denies.